**Checklist: granting web access to an agent in Claude Managed Agents**

Use this list when an agent that relies on the prebuilt toolset, `agent_toolset_20260401`, might need the web.

☐ **Begin from the recommended baseline.** Enable the prebuilt tools, set the toolset's permission policy to `auto`, and leave `web_fetch` and `web_search` disabled. A web tool is turned on only when the job needs it.

☐ **Name the need.** An agent that must discover pages needs `web_search`, which searches the web for information. An agent that must read a given address needs `web_fetch`, which retrieves content from a URL.

☐ **List both tools in `configs`.** Prebuilt tools can be enabled together or one by one through `enabled: true/false`. Write an explicit entry for each web tool, even the one that stays off. For an agent that reads one vendor's changelog at a known address:

```json
{
  "tools": [
    {
      "type": "agent_toolset_20260401",
      "default_config": { "enabled": true, "permission_policy": { "type": "auto" } },
      "configs": [
        { "name": "web_fetch", "enabled": true },
        { "name": "web_search", "enabled": false }
      ]
    }
  ]
}
```

☐ **Narrow the domains.** The web tools can be restricted with `allowed_domains` or `blocked_domains`. When the sites are known in advance, as the changelog's host is here, put them in `allowed_domains`.

☐ **Check the environment's networking.** If it is `limited`, those sites also go in the environment's `allowed_hosts`. The changelog's host would then appear in two places: `allowed_domains` for the web tool and `allowed_hosts` for the environment.